The MCP Inspector is a testing tool that connects to any MCP transport and lets a developer try out tools interactively. Running it with npx opens a UI on localhost:6274. For a remote-HTTP server running locally, such as the `build-mcp-server` scaffold, the developer selects "Streamable HTTP", pastes `http://localhost:3000/mcp` and clicks Connect.

```bash
# Interactive — opens a UI on localhost:6274
npx @modelcontextprotocol/inspector
```